Getting an answer about a web-hosted PDF takes a link, a question, a model such as `claude-opus-5-6`, and a `max_tokens` value. Text blocks in the response's `content` carry the analysis, while token consumption shows up under `usage` as `input_tokens` and `output_tokens`. In the Anthropic Python SDK, the link goes into a `document` block with a `url` source, the question follows as a `text` block, and `client.messages.create` makes the Messages API call.

```python
pdf_url = "https://assets.anthropic.com/m/1cd9d098ac3e6467/original/Claude-3-Model-Card-October-Addendum.pdf"

client = anthropic.Anthropic()
message = client.messages.create(
    model="claude-opus-5-6",
    max_tokens=1024,
    messages=[
        {
            "role": "user",
            "content": [
                {"type": "document", "source": {"type": "url", "url": pdf_url}},
                {"type": "text", "text": "Which evaluations does it report?"},
            ],
        }
    ],
)

print(message.content)
```